Running another move from standalone Claude Design will not refresh a design system that is already in Claude. Deleting the design system's artifact first doesn't make a bulk move pick it up either, because previously moved design systems are passed over. That skipping applies whenever many projects move at once, including through the "Move everything" option.